# How an administrator sets up the Microsoft 365 connector and enterprise search for Claude

Anthropic announced on October 16, 2025 that Claude integrates with Microsoft 365 and offers enterprise search across an organization's connected tools. Both features depend on an administrator acting before anyone else can use them. The steps below reflect availability as of that date.

**Confirm the plan.** The Microsoft 365 connector was available to all Claude Team and Enterprise plan customers. Enterprise search was enabled for all Team and Enterprise organizations.

**For the Microsoft 365 connector:**

1. An administrator enables the connector for the organization. This must come first.
2. Individual users then authenticate with their accounts.

**For enterprise search:**

Enterprise search takes the form of a dedicated, shared project that is personalized with the company's name. The project comes with custom prompts that help Claude search effectively across the company's tools, and with simple setup steps for connecting essential work apps.

1. An admin sets up and customizes the project for the organization.
2. The admin connects the essential tools and curates the data sources.
3. Everyone in the organization then receives access to the project automatically.

**"Enabled" does not mean ready.** Although enterprise search was already enabled for every Team and Enterprise organization, teams cannot use it until admins have customized the project and curated the data sources.

**What employees do.** For the connector, each user authenticates with an account once the administrator has enabled it. For the enterprise search project, access arrives automatically when the admin's setup and tool connections are complete.